The `aud_tenant` value on a `wag` credential tells an MCP server's authorization server which of its accounts is yours. An example is `acme-prod`. The field is optional, and you set it if the server requires one, which is typical when you hold several accounts on one server. It lives in the credential's `auth` object and is part of workload authorization grants (WAG), the by-request Claude Managed Agents beta on the Claude API.